Taking a new volunteer from first inquiry to first assignment involves a welcome, a background check, training and an introduction to the program's rules. In Claude Academy's use case "Create a volunteer management system", Claude organizes these steps into a 4-week timeline broken into phases and adds welcome materials, background check procedures and training modules. Policies, procedures, safety protocols and program information go into a 15-page volunteer handbook. The document that holds all of this is the onboarding guide.